# Who chooses the API version? `ant` and cURL on Amazon Bedrock

Command-line requests to Claude on Amazon Bedrock's `bedrock-runtime` endpoint carry an API version, and the tool determines whether you write it or inherit it.

## `ant` supplies a default

No version appears in this call to Claude Opus 5.6:

```bash
ANTHROPIC_BEDROCK_REGION=us-west-2 ant messages create \
  --model global.anthropic.claude-opus-5-6 \
  --max-tokens 1024 \
  --message '{role: user, content: "Hello, world"}'
```

The CLI sends `2026-10-21` unless told otherwise. Changing `--model` to Claude Sonnet 4.6 or Claude Opus 4.6 is therefore not enough, because models numbered 4.6 or lower don't support that version on Bedrock. For those models, pass the request body on stdin and set `anthropic_version` to `bedrock-2023-05-31` in it.

## cURL leaves it to you

A raw request to the same model goes to this URL, whose host holds the region and whose path holds the inference profile ID (the base model ID with a routing prefix):

```text
https://bedrock-runtime.us-west-2.amazonaws.com/model/global.anthropic.claude-opus-5-6/invoke
```

The body is JSON, sent with `content-type: application/json`, and it states the version itself:

```json
{
  "anthropic_version": "bedrock-2023-05-31",
  "max_tokens": 1024,
  "messages": [{"role": "user", "content": "Hello, world"}]
}
```

cURL signs with AWS credentials found in environment variables. Running `eval "$(aws configure export-credentials --format env)"` beforehand populates them from your AWS CLI configuration.

## A condition that neither tool changes

Both requests name Claude Opus 5.6, which is classed as a Covered Model. Such models have a data retention requirement to meet before any call through Bedrock: 30-day retention, unless you qualify for zero data retention.